Before Anthropic's Verification Portal can confirm access to your cloud account, that access has to be granted, and before it's granted you have to say which account you mean. The order is therefore identify, grant verification access, verify. Your cloud can take a minute to apply the setup, so a “Couldn’t verify access” message at the last step may clear if you wait and click **Try again**. Together these steps make up linking a cloud account on Claude Platform.